**Q: Typical time to production with Duvo? And how much staff time does it free?**

A: Eight weeks is the average from first conversation to production deployment with measured savings, according to Anthropic's case study on Duvo, the startup that builds Claude-based agents for retail and CPG companies. The capacity figure is the Duvo team's own estimate: 40% of team capacity freed up on average across enterprise procurement, supply chain, and retail operations by reducing manual work. The case study's summary of results states that figure as 40%+.